A graduate student finishing a thesis has three recurring needs: jotting down new chores after each supervisor meeting, seeing what falls due on a given day, and looking back at what she has already finished. She tracks all of it in Todoist and asks whether Claude could help with each step. The Todoist plugin for Claude, listed in the Claude marketplace, has five task tools:

```
add-tasks
complete-tasks
find-tasks
find-tasks-by-date
find-completed-tasks
```

Going by their names, `add-tasks` fits the notes from her meetings and `complete-tasks` fits marking work as done. The remaining three are for lookup. `find-tasks` locates tasks, `find-tasks-by-date` matches her question about a particular day, and `find-completed-tasks` matches her review of finished work.